A data engineer at a shipping company is building a log viewer and wants each row to show who triggered a tool: the model itself, or something running on the server. He has been guessing from timestamps. The Claude API's beta Messages endpoint has a field for this. Both `tool_use` and `server_tool_use` blocks accept an optional `caller` object. With `type: "direct"`, the invocation came straight from the model. The type `code_execution_20250825` marks an invocation generated by a server-side tool and carries a `tool_id` matching `^srvtoolu_[a-zA-Z0-9_]+$`. A third type, `code_execution_20260120`, also carries a `tool_id` string. Because `caller` is optional, his viewer has to handle blocks that lack it.

```json
{
  "type": "tool_use",
  "id": "call_rates_3",
  "name": "get_freight_rate",
  "input": {"route": "HAM-SIN"},
  "caller": {"type": "code_execution_20250825", "tool_id": "srvtoolu_abc123"}
}
```